**Q: Are eval transcripts enough evidence for removing instructions from a Claude app's prompt? I can't see this block doing anything useful in them.**

They have a blind spot for deletions. A transcript shows what a prompt block makes the model do. It does not show what the block prevents, or what it enables without any visible action. A rule that stops a mistake leaves no trace when it works, so it can look idle.

For that reason, a hill-climbing proposal to remove something names two groups of cases: those expected to recover and those expected to regress. If an analyzer subagent drafts the removal, give it this instruction up front so that its rationale covers both groups.